**MCP sign-ins from a link that Claude provides**

MCP sign-ins that start from a link Claude gives the user gained a confirmation step in Claude Code 2.1.353 (December 18, 2026). Once the user finished the sign-in in the browser, Claude Code asked them to confirm it, and No was the selected answer. Sessions with no way to ask the question were sent to the `/mcp` command instead.